A trial team's lead paralegal is setting up automated court checks and cannot decide how often they should run. Some of her cases are dormant, and one has a hearing in ten days. The README for the `docket-watcher` managed-agent template in Anthropic's anthropics/claude-for-legal repository recommends two cadences. Most matters run weekly. A matter runs daily if it has a hearing inside 14 days, if its posture is `trial` or late `discovery`, or if it is marked `risk: critical`. Any one of those conditions is enough. Her case with the hearing in ten days therefore belongs on the daily schedule, and the dormant ones can stay weekly unless they meet another condition. Setting the schedule is the deploying team's job and is among the steps required before the cookbook works in production.